The `agent-memory-2026-07-22` beta header belongs on Claude Managed Agents memory store calls, the requests that work with the stores holding an agent's cross-session documents. It has to appear without `managed-agents-2026-04-01`, because a memory store call carrying both values returns a `400` error. When your code sets beta headers explicitly, swap the value on those calls instead of appending a second beta. Amazon Bedrock is the exception: memory store requests there use `managed-agents-2026-04-01`, and `agent-memory-2026-07-22` shouldn't be sent.